**Asking a script reader one more question**

A film production company's tool has many agents summarize submitted screenplays in a background run. Afterward, a producer wants the main agent to go back to whichever helper read a particular thriller and ask about its ending. The main agent cannot do so.

The cause is thread lifetime in Claude Managed Agents (beta). That batch was a workflow run: the server's background execution of a program that the agent wrote to run many agents. The agent cannot send follow-up messages to a run's threads, and the server archives every one of them by the time the run ends.

A subagent, meaning an agent that receives a task delegated directly by the main agent, behaves differently. Its thread stays available until you archive it, so follow-up messages are possible. Scripts that producers will keep discussing belong with subagents.